Before letting her fixed income desk rely on an automated rates summary, a head of research wants to know the order of operations and which data services are touched along the way.

The `/macro-rates` command in the partner-built LSEG Financial Analytics Plugin, kept in Anthropic's anthropics/financial-services repository, follows seven steps and calls five LSEG tools:

1. Gather input from the user.
2. Pull macro indicators with `qa_macroeconomic`.
3. Get the yield curve with `interest_rate_curve`.
4. Decompose real rates with `inflation_curve`.
5. Analyze swap spreads with `ir_swap`.
6. Add historical yield context with `tscc_historical_pricing_summaries`.
7. Synthesize the dashboard.

Each of the five middle steps is tied to one tool. The first step collects the country and the optional timeframe and indicators, and the last assembles the results into the finished dashboard.